**Wording a request to handle reviews and failing checks**

Malik maintains a pipeline and will be in meetings all day while reviewers comment on a change that Claude opened. He wants fixes pushed as feedback arrives. Claude Tag, which works on admin-granted GitHub repositories from Slack, accepts a message like this in the thread:

```text
@Claude watch your PR #562 in acme/data-pipeline. When CI fails, fix it and push. When a review comment arrives, address it and push. Post here after each push saying what changed and why. Done means CI is green and every comment is addressed. I do the approving and merging.
```

The prompt names the pull request and repository, says how to react to each event, requests updates, and defines done. Its last sentence only states Malik's intent, and Claude can lose track of it. A GitHub branch protection rule restricting who can merge is what actually stops Claude from merging.